A free-text search for words like "safety" and "incident" is how a stargazing-guide app on the Claude API sorts records of why Anthropic staff touched its content. The developer keeps adding keywords in case new phrasing appears.

No guessing is needed. Access Transparency events on the Compliance API Activity Feed carry `reason_code`, an enum with a closed set of four values:

| Code | What happened |
| --- | --- |
| `safety_review` | Viewed in a usage-policy or safety investigation |
| `incident_response` | Viewed while investigating an incident affecting the organization |
| `policy_violation_investigation` | Preserved during a Trust and Safety policy-violation investigation |
| `csae_report` | Preserved as evidence for a child safety (CSAE) report |

The developer replaces the keyword search with exact matches: two codes describe viewing and two describe preservation. Anthropic will update its Access Transparency page if it introduces a new code.